**My Claude API client already handles HTTP 529 for busy periods. We just switched to streaming responses, so I assume the same check still covers us?**

Add a check for error events as well. During periods of high usage, a streaming Claude API response can deliver an error event called `overloaded_error`. It corresponds to HTTP 529, which is the form the error takes in non-streaming contexts. This mapping comes from the evaluation set in the Claude Cookbook's Retrieval Augmented Generation guide (July 2, 2024).

In practice, the code that reads the stream should look for `overloaded_error` among the events, while your HTTP 529 handling continues to serve non-streaming calls.